**Worked example: following one event through the Access Transparency transparency log**

Suppose a verifier notices a new `anthropic_access` event on its organization's Activity Feed and wants proof that the event is committed to the transparency log, the beta append-only record that the Compliance API serves for Access Transparency customers.

The event showed up within 2 business days of the access. Its log entry was written before the feed served it, though never before the event was eligible to be served. Had the verifier read the log a moment earlier, it might have seen the entry with no feed event yet, which is expected and is not a discrepancy.

The verifier then works through the read-only endpoints below `https://api.anthropic.com/v1/compliance/transparency_log/`:

1. `GET /checkpoint` supplies the latest checkpoint, a signed commitment to all entries.
2. `GET /keys` supplies the verifier keys for checking the signature.
3. `GET /inclusion` supplies the proof that this one event is present.
4. `GET /consistency` supplies the proof linking a checkpoint the verifier already holds to the latest.

The verifier does not take steps 3 and 4 on faith. It checks the returned hashes against the signed checkpoint. It could also skip both endpoints and compute the proofs from Merkle hash tiles fetched with `GET /tile/{level}/{index}`. Leaf bytes come in entry bundles from `GET /tile/entries/{index}`. Tiles, bundles and checkpoints all follow the C2SP tlog-tiles wire format exactly.

Suppose a tile request returns `429` midway. Even on a binary endpoint, the body is the standard Compliance API JSON error envelope. The verifier honors `retry-after`, since these endpoints share the Compliance API's limit for each parent organization. On `503` it would back off and retry, whereas `401` (invalid, deactivated or expired key) or `403` (missing scope) would call for fixing the key.